**Q: We attach some tasks to the family as a whole and some to individual people. Will the meeting prep in Claude for Financial Advisors catch both, or only the ones tied to a person?**

It is written to catch both. The plugin's pre-meeting skill (`/pre-meeting`) tells Claude to pull open CRM tasks and action items at two grains: the household record's own items and each person contact's items.

The reason is how CRMs store households. A household is often itself a record with its own id; in Wealthbox, for example, it is a contact. Tasks linked to that household record are invisible to lookups that cover only the individual contacts, so a person-by-person search would miss them.